Programmatic tool calling, in which Claude writes one script that calls several tools from Anthropic's code execution sandbox, keeps intermediate tool results out of the conversation history entirely. They never enter it. On Claude Platform the feature fits agents that show repetitive chains of small tool calls, provided those calls can run together as a single script or batch.